Kannan's result yields Σ₂ᴾ ⊄ SIZE, not NP ⊄ SIZE, and the math-olympiad plugin's verifier_patterns.md attributes this to quantifier structure. A procedure that looks for an x no small circuit computes must certify a universal (∀) claim over all such circuits, which places the diagonalizer in Σ₂ instead of NP. The plugin, found in anthropics/claude-plugins-official, uses this as its example of what a verifier catches with Pattern 35, "Count quantifiers before diagonalizing".